Aisha edited `~/.claude/settings.json` to get phone alerts whenever Claude Code waits on her approval. The `/config` screen shows the option as on, yet her phone stays quiet.

Her edit set `inputNeededNotifEnabled`, which `/config` displays as **Push when actions required**. The row reflects the value in her user settings file, but notifications follow the value saved to her account, and changing the row is what saves a value there. Since the row already shows what she wants, she changes it and then changes it back: off, then on again.

Two conditions remain. The row is visible only with feature-flag fetching on, so someone with it off won't find the row. And in a local session, Claude Code sends these notifications only while Remote Control is connected.